**`AnthropicBedrock()` works on my laptop but raises `ValueError` in a fresh container. Same Python code. Why?**

A missing region is one documented cause. When you don't pass `aws_region`, the Python client for Claude on Amazon Bedrock looks for a region in this order:

1. the `AWS_REGION` / `AWS_DEFAULT_REGION` environment variables
2. the region configured for your boto3 session or AWS profile, including `~/.aws/config`

If neither step resolves a region, the SDK raises `ValueError`. A laptop with a region in `~/.aws/config` passes at step two, and a container lacking both that file and the variables has nothing to read. Set `AWS_REGION` in the container, or name the region in code:

```python
from anthropic import AnthropicBedrock

client = AnthropicBedrock(aws_region="us-west-2")
```